**Q: Cucumber Studio MCP: which tools handle projects and scenarios?**

Five tools cover those two areas in Cucumber Studio MCP, the Model Context Protocol (MCP) server that gives AI assistants access to Cucumber Studio's testing platform. Two of them deal with projects:

- `cucumberstudio_list_projects`
- `cucumberstudio_get_project`

Three of them deal with test scenarios:

- `cucumberstudio_list_scenarios`
- `cucumberstudio_get_scenario`
- `cucumberstudio_find_scenarios_by_tags`

Projects and scenarios each have a list tool and a get tool. Scenarios have one extra tool, `cucumberstudio_find_scenarios_by_tags`, whose name indicates a search by tags, and the server's tool list has no matching tag search for projects.